`input` is the optional field of a Claude Code MCP tool hook that supplies arguments to the MCP tool. Its string values support `${path}` substitution from the hook's JSON input, the event data that Claude Code passes to the hook. In this example, `"${tool_input.file_path}"` gives the `security_scan` tool on `my_server` the path of the edited file after each Write or Edit call.

```json
{
  "hooks": {
    "PostToolUse": [
      {
        "matcher": "Write|Edit",
        "hooks": [
          {
            "type": "mcp_tool",
            "server": "my_server",
            "tool": "security_scan",
            "input": { "file_path": "${tool_input.file_path}" }
          }
        ]
      }
    ]
  }
}
```